The same history-editing bug crashes a translation-review tool on Claude Opus 5.6 but passes silently in a colleague's test on Claude Opus 5.5. Both models run the prefix check, which fails when content before a thinking block changed after Claude wrote it. Whether failure produces a 400 error depends on the model.

With `prefix_mismatch_behavior` unset, Claude Opus 5.6 returns a 400 error, while Claude Opus 5.5 has a possible 400 error: the request is either rejected or accepted. When accepted, the failing blocks reach the model like other input, they are billed, and Claude Opus 5.5 works from reasoning about content that has since changed. Message Batches API items with that parameter unset get no error, and the API can drop the failing blocks. Defensive code handles both outcomes, the 400 error and no error.